Tom, an account manager, suspects that his main supporter at a large customer has quit. A search limited to that customer would miss her, because a contact who left no longer matches their old company.

For that reason, the Common Room plugin's watchlist skill never scopes this query by the watched accounts. It queries the champion set instead, either its tag with `memberLabelId` or a contact segment that isn't defined by current company with `memberSegmentId`. The filter is `memberJobChangedAt` in the last 90 days. Claude requests `currentCompany`, `previousCompany` and `jobChangeDate` in properties, since they aren't returned by default.

The 90-day lookback exists because detection often comes weeks or months after the new role started. If Tom has no champion set, departures can't be found, and the skill tells Claude to say so.